At a community college, an instructional designer named Sofia is building a helper that suggests how to deliver a new course: lecture, lab, workshop, online or field-based. Each format has its own considerations, and she wants every one of them properly examined, with none passed over.

Her situation matches the two cases where a parallelization workflow is especially useful. The first is when each sub-task benefits from specialized prompting. The second is when thorough coverage of different possibilities is needed without overwhelming Claude with too much complexity at once. Sofia writes a dedicated prompt for each of the five formats, sends the course outline to Claude with all five prompts in simultaneous requests, and then makes a final request that compares the results and recommends a format.